`/claude-api build-eval` and `/claude-api hillclimb` serve different stages of testing Claude API cost levers (ways to cut spend). The first creates an eval that is fuller than the minimal recipe inside the `/claude-api cost-optimize` workflow. Once an eval exists, there are two routes. The workflow's validation step measures the shortlist of levers it already ranked, while `hillclimb`, given the goal "Cut cost per request", conducts a search of its own.